**Two teammates, one error, different outcomes**

At a small robotics lab, Dele signs in to Claude Code with a claude.ai subscription, and her colleague uses an API key. Dele's turns die the first time the API briefly throttles her, so she resends prompts by hand. Her colleague's sessions try again on their own.

The error is `API Error: Server is temporarily limiting requests (not your usage limit)`, a short-lived throttle unrelated to plan quota. Both machines run a Claude Code version older than v2.1.199. On those versions, only API key and Enterprise sign-ins retried the throttle, and a session signed in with a claude.ai subscription failed the turn on the first occurrence.

As of v2.1.199, Claude Code retries this error automatically with backoff before showing it, whichever way you authenticate. Moving to v2.1.199 or later gives Dele those retries.